**Our cash balance barely moved this month. Will the variance-commentary skill in Anthropic's month-end-closer plugin skip it?**

It won't. Cash is on the skill's "always comment" list, along with revenue and headcount cost, and those three are the whole list. The variance-commentary skill in the anthropics/financial-services repository tells Claude to flag a line if its absolute variance reaches the firm's materiality threshold or if the line is on that list, and either condition is sufficient. Revenue, headcount cost and cash are therefore flagged for commentary even when their variance falls below the threshold. A nearly flat cash line still gets a row in the commentary table. Any other P&L or balance-sheet line has to reach the threshold to be flagged.